Since a subagent read calls only those system tools it was handed, by exactly the names given, Claude must pass every full tool name it found, with no guessed prefixes and no trimmed list. Along with the names go the household identity, the single system to query, the schema of fields to fill, and either the review window or a statement that none applies. What comes back is that schema, filled in. Asking a system's built-in assistant a question is also treated as reading the system. These terms govern each `source-extract` dispatch in `/pre-meeting`, part of Anthropic's Claude for Financial Advisors plugin.